**Decision guide: is compaction the right tool for your Claude API agent?**

Compaction, tool-result clearing and memory all have first-party support in Anthropic's API, and they share an aim. Each keeps the agent's working set small so that the context window does not fill. Models with a 200K-token window then avoid stopping mid-task, and models with a 1M-token window avoid degraded recall. The questions below help sort out which one fits.

**What is growing?**

| Main source of growth or need | Technique |
|---|---|
| Agent reasoning text, user back-and-forth, decisions made over a session | Compaction: summarize the conversation and continue from the summary |
| Old tool output that can be fetched again | Tool-result clearing: drop the results, keep the record of the call |
| Progress that must last across tasks and sessions | Memory: write notes to persistent external storage |

Compaction has broad reach within a conversation, since it handles all context growth and not just tool results.

**Can you afford the summarizer?** Compaction costs inference, because a model has to run to write the summary. Weigh that against leaving the context alone. Prefill latency, the time spent processing the context on a turn, scales with context length, and an unmanaged agent processes its entire context every turn whether or not the content still helps.

**Can you tell what is safe to lose?** The central trade-off is deciding what the summary must retain and what it can drop. Overly aggressive compaction can discard subtle but critical context, and the importance of that context may only become apparent later. An agent comparing model organisms for aging research, for example, might lose a cohort cost figure that its final synthesis turns out to need. If such details matter, write the compaction prompt to keep them.